**Q: Our sales team's numbers fell and I want Claude to help figure out why. I'm worried it'll latch onto one explanation and run with it. How should I set up the prompt?**

Use process steps, which are specific steps for Claude to follow before it reaches a conclusion. For a drop in sales performance, walk it through five areas:

```
Analyze why our sales team's performance dropped.

Steps:
1. Examine market metrics
2. Examine industry changes
3. Examine individual performance
4. Examine organizational changes
5. Examine customer feedback
```

Naming each area guides Claude across all of them rather than letting it focus on just one potential cause. This is a case where you want multiple angles considered, which is where step-by-step instructions belong in a prompt.